`parallel-deep-research` is a skill in the Parallel plugin for Claude with a strict trigger. Its description says to use it ONLY when the user explicitly says 'deep research', 'exhaustive', 'comprehensive report' or 'thorough investigation'. The description also warns that the skill is slower and more expensive than `parallel-web-search`.